**Opening a PDF, image, notebook or text file (TypeScript Agent SDK)**

One tool covers local text files, images, PDFs and Jupyter notebooks in the TypeScript Agent SDK, and its name is `Read`. To get only the first five pages of a PDF, the input carries the page range as a string in `pages`:

```typescript
const input: FileReadInput = {
  file_path: "report.pdf",
  pages: "1-5",
};
```

In `FileReadInput`, `file_path` is the single mandatory field. Besides `pages`, a call may include `offset` and `limit`, both numbers, and the boolean `allow_large` (Agent SDK v0.3.296 or later).